Eleven seconds of frozen, dead-looking video is what the QuickDesign skill says comes out when a closing segment starts from a picture of the subject already at rest, for example lying down or with hands at the sides and mouth closed. The cause it gives is that the video model, Seedance (QuickDesign's CLI lists Seedance 2.0), has no movement left to make from a final pose. Hence the skill's cardinal rule for the closer segment: no "still life" reference image.